After a company merger, Rafael has a long backlog of connectors that staff asked for. His loop approves them one after another, and partway through it receives a `429`, although he believes he stayed within the Admin API's request limits.

A second limit applies. With Approve Connector Request, `POST /v1/organizations/connector_requests/{directory_connector_id}/approve`, approvals that enable a connector are rate limited for each organization, beyond the Claude Admin API's request limits. A `429` means that nothing changed: that call enabled no connector and approved no member. Rafael has nothing to clean up, so his loop can put the `mcpd_` listing ID back in its queue and send it again later.

The endpoint is part of the Connectors API, in beta and available to Claude Enterprise organizations only. Claude Platform (Claude Console) organizations and those with HIPAA readiness enabled cannot use it.